"Am I supposed to approve every single thing it does?" asks Ingrid, who runs volunteer scheduling for a food bank. Claude now handles a continuing job in her channel, yet she still spells out each task as she did on the first day, and she is no less busy.

When Claude Tag runs ongoing work, meaning a responsibility Claude carries over time in a team's channels, the person's role changes. It moves from task-by-task direction to setting goals and directing larger projects. Ingrid sets the standard once, Claude handles the routine cases, and she reviews only the decisions that matter.

In practice she posts one message in the channel that gives the goal, says what Claude owns and names the decisions to check with her. She got to this point by verifying Claude's earlier work first, and she keeps correcting it in the thread when it misses something.